An online bookstore writes product blurbs with Claude from a script on EC2 and plans to move that script to ECS next quarter. The developer expects to rewrite the sign-in code for each kind of compute and has started sketching a separate adapter for each.

Those adapters are unnecessary with Workload Identity Federation (WIF), the way an AWS workload authenticates to the Claude API by exchanging an AWS-signed identity token. The AWS STS `GetWebIdentityToken` API returns an OIDC token, signed by AWS, that asserts the caller's IAM identity. It relies on the workload's ambient AWS credentials, meaning the ones the environment already supplies. For that reason, the same integration covers Lambda, EC2, ECS, and EKS.

The bookstore's code calls `GetWebIdentityToken` with `https://api.anthropic.com` as the audience and passes the result to the Anthropic SDK's federation credentials. That integration carries over from EC2 to ECS.